**Decision guide: Zoom classic scopes whose names can mislead**

A scope's name does not always predict which APIs sit under it. The Zoom plugin for Claude, a partner-built plugin in anthropics/knowledge-work-plugins, includes a reference of Zoom's classic OAuth scopes that pairs scopes with their associated APIs. The cases below come from that reference.

**If the app creates Zoom Docs files or changes their metadata,** choose `docs:write:admin` ("Edit basic info of a file"). Its two APIs create a new file and modify the metadata of a file.

**If it reads a file's metadata or lists a file's children,** those two APIs belong to `docs:read:admin` ("Get basic info of the file"). They are not among the APIs listed for `docs:write:admin`.

**If it removes files,** add `docs:delete` or `docs:delete:admin`. "Delete a file" is the only API associated with either one, and the write scope `docs:write:admin` does not list it.

**If it lists contact groups or their members,** `contact_group:read:admin`, under the IM Group category, covers both listings.

**If it fetches one contact group,** look at the write scope. "Get a contact group" is listed under `contact_group:write:admin` and not under the read scope. The write scope also covers creating, updating and deleting a contact group, and adding or removing its members.

**If it works with clinical notes,** the Integration Healthcare category offers `clinical_note:read:admin` ("Read Clinical Notes") and `clinical_note:update:admin` ("Update Clinical Notes"). The plugin's reference shows no associated APIs for either, so for these two it provides only the name and description to choose by.